**Question:** I ran scanpy's QC function on my scATAC-seq matrix and got a column called `n_genes_by_counts`. So scanpy has mapped my peaks to genes and is counting genes per cell, right?

**Answer:** No. On single-cell ATAC-seq data, `n_genes_by_counts` from `sc.pp.calculate_qc_metrics` represents the number of peaks per cell, despite its name, and `total_counts` represents fragments per cell. The PeakVI reference in the scvi-tools skill of Anthropic's Bio-Research plugin notes that the first column should be renamed, and it copies both into columns whose names match their meaning, `n_peaks` and `total_fragments`:

```python
sc.pp.calculate_qc_metrics(adata, inplace=True)

adata.obs['n_peaks'] = adata.obs['n_genes_by_counts']
adata.obs['total_fragments'] = adata.obs['total_counts']
```

Here `sc` is scanpy and `adata` is the loaded peak-cell matrix. The reference goes on to use `n_peaks` for filtering cells before it trains PeakVI, the scvi-tools model for this data type.